**Nothing to say in the instructions**

Chiara automates builds for a robotics lab. She defines an agent for Claude Code at launch mainly to set its tool list, and she pads its instructions with a throwaway sentence because she assumes the field can't be blank.

It can be blank. In a definition passed as JSON to the `--agents` flag, `prompt` is the agent's system prompt, and it may be empty on Claude Code v2.1.281 or later.

An empty value has a specific effect with `--agent`, the separate flag that selects an agent as the session's agent. When the selected agent has an empty `prompt` and also has no `memory` field, the session's system prompt stays unchanged. Both conditions must hold. Chiara checks her version, removes the filler sentence, and leaves `memory` out of the definition.